**Q: Finance wants savings, so I'm about to downgrade our Claude model. Anything to try first?**

Check for an upgrade before a step-down. If your workload runs a model one or two generations behind the current one in its tier, changing the model string can be the cheapest lever. In Anthropic's published runs, the cheapest upgrade was often the new model at a lower effort setting.

The saving is not guaranteed, so measure it on your workload before promising finance a number. Plan for it as a migration too:

1. Handle the breaking changes for the target model.
2. Re-run the prompt audit, the review of your prompts, skills and tool descriptions.
3. Re-sweep effort, starting from the new model's default.